An integration that wants to avoid processing the same Zoom Smart Embed event twice needs a value that identifies the event. The Smart Embed Event Contract, a phone-skill reference of the Zoom plugin for Claude in Anthropic's knowledge-work-plugins repository, names one in its field-level reliability notes: `event.id`, which it says "can be used for deduplication/idempotency."